Two unlisted fields have to go into the requests that a moving company's quote-email drafter sends to Claude from Java: one at the top of the body and one inside the metadata object. The developer reaches for the same method name on both builders.

In the Anthropic Java SDK the name depends on the level. A params class such as `MessageCreateParams` uses `putAdditionalBodyProperty()` on its builder. A nested class such as `Metadata` uses `putAdditionalProperty()`. Each takes a name and a `JsonValue`, the SDK's raw JSON type.

```java
MessageCreateParams params = MessageCreateParams.builder()
    .maxTokens(1024L)
    .addUserMessage("Draft a quote email")
    .model(Model.CLAUDE_OPUS_5_6)
    .putAdditionalBodyProperty("secretProperty", JsonValue.from("42"))
    .metadata(Metadata.builder()
        .putAdditionalProperty("secretProperty", JsonValue.from("42"))
        .build())
    .build();
```

The readers follow the same split: `_additionalBodyProperties()` on the built params and `_additionalProperties()` on the built nested object. For security reasons, both methods should receive only trusted input data.